**Zoom workspace assets: is there a non-admin scope just for reading them?**

None is listed. The granular-scopes reference in the Zoom plugin, from Anthropic's knowledge-work-plugins repository, gives every Zoom Workspaces asset endpoint an `:admin` scope and nothing else. Reading uses `workspace:read:asset:admin`, which covers both Get a workspace asset and Get all workspace assets. The remaining three follow the action being taken: `workspace:write:asset:admin` for Create a workspace asset, `workspace:update:asset:admin` for Edit a workspace asset, and `workspace:delete:asset:admin` for Delete a workspace asset. An app that only displays assets still has to request the admin read scope.